**Q: I set `GIT_SSL_NO_VERIFY` on our Claude Code self-hosted runner to get past a re-signing proxy. That turns off certificate checks, so why does the clone still fail?**

The variable doesn't turn checks off for that clone. On a runner with Claude Code v2.1.283 or later, the runner's own clone through Anthropic-managed git (the mode where Anthropic serves a session's git) checks certificates even when `GIT_SSL_NO_VERIFY` is set. A re-signing proxy signs with a private certificate authority, so the clone fails until git trusts that CA.

Establish the trust in one of two ways: install the CA in the runner host's system certificate store, or set `GIT_SSL_CAINFO` to a PEM file of your CAs, such as `GIT_SSL_CAINFO=/etc/ssl/corp-ca.pem`. Self-hosted environments are in public beta on Team and Enterprise plans.